On a single host behind a bakery chain's ordering site, self-hosted Claude Managed Agents runs under Docker Compose. The backup has loaded cleanly into a second database, only the `postgres` service is up, and the developer wants the restored data to take over without touching any settings. One command, run from the old Compose directory, renames both databases:

```bash
docker compose exec -T postgres sh -c 'psql -U "$POSTGRES_USER" -d postgres \
    -c "ALTER DATABASE $POSTGRES_DB RENAME TO ${POSTGRES_DB}_upgraded" \
    -c "ALTER DATABASE ${POSTGRES_DB}_restored RENAME TO $POSTGRES_DB"'
```

The first statement moves the current database aside with an `_upgraded` suffix, where it stays on disk. The second gives the `_restored` copy the original name. Type `$POSTGRES_USER` and `$POSTGRES_DB` exactly as shown, since the container supplies their values.